Your sign-in request is the request that a connector's authorization server sends to `auth.claude.com` to ask who the person is. In connector sign-up with Claude, which is in beta, it follows these rules:

* The redirect URI is the one that points to your authorization server.
* `state` is the random value under which you saved Claude's authorization request in the browser session.
* Your `nonce` and code verifier are stored under that same random value.
* None of the values from Claude's request is reused.